Getting canceled connectors back in front of Anthropic takes two steps in order. Let the review of your OAuth app finish, and then submit the connector review request once more. This applies when an edit to the app started that review and canceled your open request, which left the connectors at **Test link only** or **Not approved**. The procedure is part of sign-up from your connector, the **Continue with Claude** dialog box in the Signing in with Claude beta.